**Code review: an `.env` change for the egress gateway**

*Context:* a team running self-hosted Claude Managed Agents on Docker Compose wants agents to call an API with an environment variable credential. With that credential type, the sandbox contains a stand-in value, and the egress gateway (`cma-egress`) writes the real secret into requests bound for the hosts on the credential's list. The pull request adds these lines to `.env` and also introduces an `egress` section in `compose.config.yaml`:

```bash
CMA_EGRESS__ALLOWED_HOSTNAMES=*.github.com
COMPOSE_FILE=docker-compose.yml
```

**Comment 1: replace the wildcard.** The allowed list takes exact public hostnames only. Use `api.github.com`, then add, with commas between them, the other hosts that the agents' commands fetch files from. Once the gateway is up, all sandbox internet traffic passes through it, and it reaches nothing beyond `egress.allowed_hostnames`.

**Comment 2: the gateway's file is never loaded.** `COMPOSE_FILE` has to include `docker-compose.egress.yml`. Any further Compose file that this stack relies on belongs on the same line.

**Comment 3: drop the `egress` section from `compose.config.yaml`.** The gateway's Compose file already provides the server's other `egress` settings.

**Comment 4: check the deploy shell.** If it exports `COMPOSE_FILE`, that value overrides `.env`. Unset it.

**Comment 5: custom image.** This repository builds its own sandbox image, so the worker must be started through `cma-with-egress`.

The corrected `.env` lines are:

```bash
CMA_EGRESS__ALLOWED_HOSTNAMES=api.github.com
COMPOSE_FILE=docker-compose.yml:docker-compose.egress.yml
```

The `.env` file lives next to `docker-compose.yml`. From that directory, bring the stack up with `docker compose up --build -d`.